On a staging server for a PHP e-learning catalogue, the developer exported `ANTHROPIC_API_KEY`, the variable she knew from the direct Claude API, and then tried to connect to Claude on Microsoft Foundry with an empty call to the client factory. Two things were missing from that setup.

First, the Anthropic PHP SDK's `Foundry\Client::fromEnvironment()` reads its API key from a variable of its own, `ANTHROPIC_FOUNDRY_API_KEY`. Second, the method must be told where to connect: `baseUrl` or `resource` is required. A Foundry `baseUrl` has the form `https://<resource>.services.ai.azure.com/anthropic/v1`.

```php
use Anthropic\Foundry;

// Key comes from ANTHROPIC_FOUNDRY_API_KEY
$client = Foundry\Client::fromEnvironment(
    baseUrl: 'https://<resource>.services.ai.azure.com/anthropic/v1',
);
```

She fills in the `<resource>` placeholder with her own resource name. The constructor of `Foundry\Client` is private, so `fromEnvironment()` is used in place of `new`.